**I grouped artifact activity by RBAC group and assumed the rows would add up to the org total. They come out higher. What am I missing?**

Group rows can overlap. On the Claude API's beta Get Artifact Activity endpoint, `GET /v1/organizations/analytics/artifacts`, `group_by[]=rbac_group_id` attributes each user to every group they held at any point during the requested UTC day. A member who belonged to two groups that day, or moved from one to another, is attributed to both. The grouped rows are therefore not an exclusive partition, and summing them can count the same activity more than once. Use the ungrouped query for organization-level figures.

For reference, `group_by[]` accepts `product`, `user_id` and `rbac_group_id`, singly or in combination, with at most 100 entries.